Backend developer Oleksandr works in Claude Code daily, yet none of his usage appears under his client's cost code, and nothing ever warned him.

The code comes from project tags (beta, Claude Enterprise plans). Claude Code has no project picker, and with no project set, usage goes untagged silently. Setting one requires Claude Code 2.1.305 or later, or Claude Desktop 3.6556.1 or later, and works in the terminal or on desktop.

He opens the project in Claude and copies the ID after `/project/` in its URL, stopping at any question mark. He then adds it to `.claude/settings.json` in a repository, or to `~/.claude/settings.json` to apply it across repositories:

```json
{ "attributionProject": "PROJECT_ID" }
```

A repository's setting takes effect after he trusts the folder when Claude Code asks. The file must stay valid JSON, because a stray comma can break Claude Code on that computer.